**How to list organization rate limits on the Claude API, AWS and Google Cloud**

To see the Messages API rate limits that apply to your organization, send a GET request to a URL that ends in `/v1/organizations/rate_limits`. The start of the URL and the authentication depend on the platform.

*Claude API.* Call `api.anthropic.com` and send your API key as a bearer token. The `anthropic-version` header is optional.

```bash
curl https://api.anthropic.com/v1/organizations/rate_limits \
    -H 'anthropic-version: 2026-10-21' \
    -H "Authorization: Bearer $ANTHROPIC_API_KEY"
```

*Claude Platform on AWS.* Use the regional host and have curl sign the request with SigV4. The access key pair goes in `--user`, while the session token and the workspace ID travel as headers.

```bash
curl https://aws-external-anthropic.$AWS_REGION.api.aws/v1/organizations/rate_limits \
    -H 'anthropic-version: 2026-10-21' \
    --aws-sigv4 "aws:amz:$AWS_REGION:aws-external-anthropic" \
    --user "$AWS_ACCESS_KEY_ID:$AWS_SECRET_ACCESS_KEY" \
    -H "x-amz-security-token: $AWS_SESSION_TOKEN" \
    -H "anthropic-workspace-id: $ANTHROPIC_AWS_WORKSPACE_ID"
```

*Google Cloud (Anthropic managed).* Place your project in the URL on `claude.googleapis.com`, and obtain the bearer token from gcloud's application default credentials. The path passes through `locations/global/claudeOrganization/invoke` before it reaches the endpoint.

```bash
curl https://claude.googleapis.com/v1/projects/$ANTHROPIC_GOOGLE_CLOUD_PROJECT/locations/global/claudeOrganization/invoke/v1/organizations/rate_limits \
    -H 'anthropic-version: 2026-10-21' \
    -H "Authorization: Bearer $(gcloud auth application-default print-access-token)"
```

Two of the three calls use an `Authorization: Bearer` header, but with different credentials: an Anthropic API key on the Claude API and a gcloud access token on Google Cloud. The AWS call relies on the SigV4 signature instead, and `$AWS_REGION` appears twice in it, once in the host name and once in the `--aws-sigv4` string. Set the environment variables for your platform before running the command.